**The macOS broker redirect URI for Claude Desktop**

Brokered sign-in on a Mac, which goes through the OS identity broker, needs `msauth.com.anthropic.claudefordesktop://auth` registered as a redirect URI on the Entra app dedicated to the local Microsoft 365 connector. An administrator confirming the change should look under **iOS / macOS**, where the URI appears after saving. A missing registration is the cause when sign-in from Claude Desktop on 3P fails with "no reply address provided", which carries the error code `AADSTS900971`.